A freelance illustrator has money spread over several accounts and is tired of checking each one separately. She would rather see everything together and simply ask questions about it in ordinary language.

Moneytree is a plugin listed in the Claude marketplace, at claude.com/marketplace/plugins/moneytree, that addresses this need. Its tagline is "Explore your financial data through conversation". According to the listing, connecting Moneytree to Claude brings all of a person's finances into one place, ready to explore by asking. That fits the illustrator's problem in two ways: the scattered finances are gathered together, and the way to look through them is a conversation with Claude. To start, she opens the Moneytree page in the marketplace, selects "Add to Claude" and connects Moneytree, after which she can explore her financial data by asking questions.